**Q: Our highest-value AI idea is a customer-facing application. If the upside is big enough, it makes sense as our first pilot, doesn't it?**

A: Not according to Anthropic's Enterprise AI Transformation Guide. The second of its two critical guidelines for choosing a pilot is to prioritize projects where failure creates minimal business disruption. In practice, the guide says to avoid selecting customer-facing applications or mission-critical processes for initial pilots "regardless of their potential value," so a large upside doesn't create an exception. The advice applies to initial pilots specifically. One of the guide's example starting points is an internal chatbot that might answer common IT and support questions.